A database, a server API key and a set of workers that belong to a single tenant: that is what keeps one tenant apart from the rest in self-hosted Claude Managed Agents. The same arrangement applies when the thing to separate is a trust level, for instance untrusted code that must stay away from trusted code, or workers connected to systems that not all callers are allowed to use. In both cases the answer to multitenancy is a dedicated deployment.